**Keeping tier placement open to change**

Tier assignments in a differentiated social studies lesson rest on that lesson's evidence and are not fixed ability tracks, so the teacher plan must say explicitly that they can be revised. The basis for revising them is a concrete readiness prompt given mid-lesson or at the end, such as a tiered exit ticket; a note to "monitor students" falls short. These two requirements, called flexible-grouping language and the formative check, are part of rule R5 in the social studies reference of Anthropic's `k12-lesson-differentiation` skill.